**Choosing where to put a Claude Code hook**

Who should get a hook determines which JSON file it belongs in. A hook for the whole team goes at project level, in the repository's `.claude/settings.json`. One that a developer wants in every project goes at user level, in `~/.claude/settings.json`. A personal hook for a single project that should stay out of commits goes in the local file, `.claude/settings.local.json`. Between the first two, the project level wins over the user level. Organizations wanting control over Claude Code can also use enterprise-managed policy settings.